While tidying up, a podcast producer named Femi deleted a recorded Zoom interview by mistake. He now wants a helper app that can restore his recordings as well as clear them out.

The permission he needs is `recording:write`, "View and manage your recordings". The `classic-scopes.md` file in the Zoom plugin of Anthropic's `knowledge-work-plugins` repository lists it among Zoom's classic OAuth scopes (named app permissions). Its APIs delete meeting or webinar recordings, recording files and transcripts, and they recover meeting recordings or a single recording. They also get a meeting transcript, update meeting recording settings, update an archived file's auto-delete status, create recording registrants, update a registrant's status and update registration questions. Femi's restore step uses Recover a single recording.

If the studio later manages all user recordings, `recording:write:admin` lists the same APIs plus Delete a meeting's archived files.